An internal investigator, Noor, has a flagged Claude artifact version in front of her and needs to know which conversation it came from. Searching by title turned up several candidates and no certainty.

The Claude API compliance endpoint "Get artifact metadata" links the two. She requests the version by its ID:

```bash
curl https://api.anthropic.com/v1/compliance/apps/artifacts/$ARTIFACT_VERSION_ID \
    -H 'anthropic-version: 2026-10-21' \
    -H "Authorization: Bearer $ANTHROPIC_COMPLIANCE_API_KEY"
```

The JSON response includes `claude_chat_id`, a string that identifies the chat the artifact belongs to. Noor copies that value into her case notes as the artifact's parent conversation. The same field lets a script group many artifact versions by the chat they belong to.